**Can one Claude connector use our identity provider and Claude-issued sign-in together? And am I stuck with whichever I pick?**

A connector uses a single identity source at a time, and the choice isn't permanent. Enterprise-managed auth, which lets admins on Team and Enterprise plans provision connectors centrally, offers two sources. IdP-managed has your identity provider sign users in and is generally available. Claude-issued has Claude sign in current members of your organization and is in beta. You select one for each connector on the Connect step of Managed authorization setup, and you can switch it later on that same setup screen. Claude-issued is only an option where the connector's provider supports it.